Writing SQL, exploring data, visualizing it, analyzing it statistically, validating it and building interactive dashboards each have a dedicated skill for Claude. In that order, the six skills are named `sql-queries`, `data-exploration`, `data-visualization`, `statistical-analysis`, `data-validation` and `interactive-dashboard-builder`. They are bundled in the Data Analyst plugin, part of Anthropic's GitHub repository anthropics/knowledge-work-plugins.